**Half of the safety steps run inside the SDK**

Limiting where `navigate` may go, restricting file transfers, and putting a gate before consequential actions have something in common: you supply the rules and the SDK enforces them. In the beta browser toolset for Python and TypeScript, these are steps 1, 4 and 5 of six. They correspond to a URL policy that turns away any URL the task doesn't require, confinement of uploads and downloads (leaving uploads off is the alternative), and the `confirm` callable.